Marta administers software for a mid-sized architecture practice in Lisbon. Whenever a new vendor is proposed, she fills in a summary sheet that has one box for privacy and another for security. For Anthropic, she started looking for two separate position statements, one for each box.

Anthropic answers the question of its approach to GDPR (the General Data Protection Regulation) and related issues by addressing both topics at once. The company says it approaches data privacy and security holistically, taking the two together. Marta can accurately write that single description across both boxes of her sheet. For the specifics of how Anthropic handles personal data, she should read its Privacy Policy, its Data Processing Addendum, and its Help Center articles.